An industry analyst writing about risk software wants to know where Inscribe intended to take its product next. At the time of Anthropic's case study, Inscribe planned to expand its suite of AI Risk Agents, the Claude-powered tools it offers banks and fintechs, to automate and improve fraud, credit, and compliance workflows. CTO Conor Burke stated the goal: "We're driving towards mass adoption of AI in financial services, helping the industry achieve the full potential of digital transformation." The company also saw its partnership with Anthropic as key to staying at the forefront of AI innovation in the financial sector. These were plans and goals as Inscribe described them then.